**Q: First week with the Claude API beta. Which calls do I need to set up an environment, find it again and change it later?**

Four endpoints cover that:

```
POST /v1/environments
GET  /v1/environments
GET  /v1/environments/{environment_id}
POST /v1/environments/{environment_id}
```

The first creates a new environment with the configuration you specify. The second lists environments and supports pagination, meaning that results can be fetched a page at a time. The third retrieves a specific environment by its ID. The fourth updates an existing environment's configuration. Both creating and updating are POST requests: creation goes to `/v1/environments`, while an update includes the `{environment_id}` of the environment being changed.